**Q: I've been treating stop sequences as one string per request when calling Claude on Amazon Bedrock. Can I set several, and if so, does the first in my list take priority?**

Several are allowed at once. Stop sequences are a list of strings that end Claude's response, and Claude stops at whichever one it encounters first while generating. In Python, with the `chat` helper from the Claude with Amazon Bedrock course on Claude Academy, which forwards the list as `stopSequences` inside `inferenceConfig`:

```python
messages = []
add_user_message(messages, "Count from 1 to 10")

chat(messages, stop_sequences=["5", "3, 4"])
```

When counting upward, "3, 4" comes before "5", so it is encountered first even though it is listed second. The matched string is not included in the response.